**Q: I usually break up long functions with little comment headers. How does the anthropic-sdk-python codebase want a function body laid out?**

Use blank lines. CLAUDE.md, the repository's contributor guide, says not to use a comment as a separator where a blank line will do. Keep the statements of one step together and put a single blank line between steps: the guard clauses, the setup, the call, and the handling of its result. A `return` stays with the statements that compute its value, and a short body that does one thing stays packed.

The guide's example has a guard, one blank line, then the computation with its `return`:

```python
def retry_delay(self, attempt: int, *, response: httpx2.Response | None = None) -> float:
    if response is not None and (retry_after := parse_retry_after(response)) is not None:
        return min(retry_after, MAX_RETRY_DELAY)

    delay = min(INITIAL_RETRY_DELAY * 2**attempt, MAX_RETRY_DELAY)
    jitter = 1 - 0.25 * random()
    return delay * jitter
```